Two volunteers each collected publisher sites for a board-game rules assistant, and a script joined their files into one list of 71 lines. Several publishers appear twice. The developer wants the agent to read only these sites, but creating it returns a 400 `invalid_request_error`.

Claude Managed Agents sets size rules for every `allowed_domains` or `blocked_domains` list on the `web_search` and `web_fetch` tools. A list needs between 1 and 64 domains, each domain must be 1 to 255 characters long, and the same domain may not appear twice within one list.

The script should remove repeats first and then count. If more than 64 remain, entries that share a parent can often be merged, since a listed domain also covers its subdomains: `example.com` replaces both `rules.example.com` and `faq.example.com`. Each tool carries its own list, so the limits apply to each list separately.